The `Message` object built by an Anthropic SDK's accumulation helper, the tool that collects a Claude Messages API stream's events, is identical to what the non-streaming call returns. That call is spelled differently by language:

| Language | Non-streaming call |
|---|---|
| Default form (as in Python) | `client.messages.create()` |
| Go | `client.Messages.New()` |
| C# | `client.Messages.Create()` |
| Java, Rust | `client.messages().create()` |
| PHP | `$client->messages->create()` |